Writing `0123` in the YAML settings file of a self-hosted Claude Managed Agents server is wrong whichever type the setting has. For an integer setting, the leading zero breaks the rule of plain digits with no sign, leading zero, or underscore. For a text setting, the bare value resembles a number, so startup might fail or Helm might silently alter it. The safe form there is `"0123"`, and text resembling a boolean needs quotes too. A duration setting always carries a unit, for example `30s`, `5m`, or `1h`.